Any Claude model, one traceable API: this describes four platforms, among them Microsoft's. A developer there can capture Messages API requests with OpenTelemetry, a vendor-neutral standard that records each request as a trace for viewing in an existing observability platform, and the model chosen does not matter. The same developer will find no OpenTelemetry entry for Managed Agents. That is the listed coverage on Microsoft Foundry.